Above 400 lines, a file written with Claude Code's Write tool is not matched line by line in the replay; every old line is marked removed, followed by every new line marked added. To have the old text at all, the mod reads it from disk right before the write. This is the Write behavior of Replay Theater, the edit-replay mod shared in anthropics/claude-code-playground.